**`platform_memory_store_archived`**

`platform_memory_store_archived` is the activity type in Anthropic's Compliance API feed (`GET /v1/compliance/activities`) that records the archiving of an agent memory store. Once archived, a store rejects new memory writes, and it cannot be attached to new sessions. Two operations stay available on it: deletion and redaction remain permitted for privacy scrubbing. The type can be used as a value of the `activity_types[]` filter.